**"Delete" for Claude smart reports**

Deleting a smart report, a Claude Enterprise analysis of team usage, takes two stages, because the report has to be archived first:

1. Go to Analytics > Smart reports (claude.ai/analytics/insights).
2. Open the report's three-dot menu and select "Archive."
3. Toggle on "Show archived" at the top of the page.
4. Open the report's three-dot menu again and select "Delete."
5. Click "Delete report."

Admins can delete any report.